**Request headers (Claude for Microsoft 365)** is a Claude for Government setting that adds extra headers to each request that Claude for Microsoft 365, the add-in for Excel, Word, and PowerPoint, sends to Claude. There are none by default. Each member's add-in receives the headers, and they are hidden after you save them. The setting is on the **Config** page of the admin portal under **Sessions and access**.